**I've been building in Minecraft for years with Litematica. If I ask the House Blueprints for Minecraft plugin for a lighthouse, do I get a schematic I can load, or just a description?**

You get a schematic. The plan that House Blueprints for Minecraft produces through Claude has four parts. There is a picture of the build, the list of blocks it needs, and every layer of it from the ground up. Alongside those comes a schematic file made for Litematica or WorldEdit, so Litematica is one of the two tools that the plugin's listing in the Claude marketplace names for the file.